**Q: I'd like a Claude Code slash command that reviews whatever files I've changed in Git. How do I get the list of changed files into the prompt?**

Use inline bash execution, written as an exclamation mark followed by a shell command in backticks. The "Standard Command" example in the frontmatter reference of the plugin-dev plugin's command-development skill does this. It pairs a `description` with `allowed-tools: Bash(git:*), Read`, where `Bash(git:*)` limits Bash to git commands, and it embeds the changed file names by running `git diff --name-only` inline:

```markdown
---
description: Review Git changes
allowed-tools: Bash(git:*), Read
---

Current changes: !`git diff --name-only`

Review each changed file for:
- Code quality
- Potential bugs
- Best practices
```